**I added a backdrop to my Claude Code mod's theme, and now the text colors I picked for messages don't apply in the Desktop app. What am I missing?**

Over a backdrop in the Code tab, a text color shows only on a background that is solid or nearly solid. Set a solid `backgroundColor` on `UserMessage`, `AssistantMessage`, and `ToolUse` wherever you color their text. Those keys of the `style` object cover your messages, Claude's text blocks, and tool call rows.

The rule also covers text colored indirectly through `Text` or `Heading`. A `color` on `Heading`, for example, needs a solid background on `AssistantMessage`, since headings are in Claude's replies:

```javascript
const style = {
  Heading: { color: '#1c1c1f' },
  AssistantMessage: { backgroundColor: '#e9e9ec' },
}
```

Pass `style` and the backdrop in the same `$.theme.set` call.